**Q: My understanding is that the rebalance review reports the analytics platform's advisory fee setting but won't change it. Correct?**

Correct. The portfolio-rebalance-review skill in Anthropic's Claude for Financial Advisors plugin notes that the platform's analyses carry an advisor-level fee preference, which affects its net figures. Claude is told to state that preference in the drift analysis's Data Note beside the figures, and to note where it differs from the net-of-fees basis that Step 1's performance figures already use. The skill tells Claude never to write the preference. It classes changing it as a billing action, not an analysis artifact, and therefore out of scope.